An on-call engineer at a logistics firm finds only "400" in the logs of a nightly script that inventories the tools employees have linked to Claude. The number alone does not tell him what went wrong.

The script calls the Claude API's List Connectors endpoint, which lists an organization's Connectors (remote MCP servers added for its members). An endpoint-specific code such as `too_many_connectors` is the value of `error.details.error_code` in the response body, so he logs that field:

```bash
curl https://api.anthropic.com/v1/organizations/connectors \
    -H 'anthropic-version: 2026-10-21' \
    -H 'anthropic-beta: ce-connectors-2026-09-16' \
    -H "Authorization: Bearer $ANTHROPIC_API_KEY" \
  | jq '.error.details.error_code'
```

He keeps logging the status too, since the endpoint can also return the Claude API's general HTTP errors. The Connectors API is a beta for Claude Enterprise organizations only; Claude Platform (Claude Console) organizations and organizations with HIPAA readiness enabled cannot use it.